Months after launch, a meal-planning service on Claude Platform on AWS adds a step that creates a record for each subscriber and requests an enrollment link. The developer adds the new permissions to an IAM statement scoped to the production workspace ARN, and the calls are not authorized.

The user profile actions are account-scoped, like `ListWorkspaces`. A statement whose `Resource` is a workspace ARN never grants them, so they need `Resource: "*"`. All six carry the `aws-external-anthropic` prefix:

| Action | Route |
| --- | --- |
| `CreateUserProfile` | `POST /v1/user_profiles` |
| `ListUserProfiles` | `GET /v1/user_profiles` |
| `GetUserProfile` | `GET /v1/user_profiles/{id}` |
| `UpdateUserProfile` | `POST /v1/user_profiles/{id}` |
| `DeleteUserProfile` | `DELETE /v1/user_profiles/{id}` |
| `CreateUserProfileEnrollmentUrl` | `POST /v1/user_profiles/{id}/enrollment_url` |

For this step, the developer moves `CreateUserProfile` and `CreateUserProfileEnrollmentUrl` into a separate statement whose `Resource` is `"*"`.